The admin block is in the file, yet a newly added workspace resource for a genealogy research tool isn't using it. The developer assumed that Anthropic's Terraform provider would route organization-level work to the organization-level credential automatically.

It doesn't. Any resource with no `provider` line falls to the default block, the one without an alias. When organization access on the Claude API sits in an aliased block, every organization resource and data source has to name that block:

```hcl
provider "anthropic" {
  alias           = "admin"
  organization_id = var.organization_id
  profile         = "admin"
}

resource "anthropic_workspace" "research" {
  provider = anthropic.admin
  name     = "research"
}
```

The `admin` profile comes from an organization admin running `ant auth login --profile admin --scope org:admin`. That login also makes `admin` the active profile, and `ant profile activate default` switches back.